**Q: I'm new to the TRES Finance plugin for Claude Code. What should I type to get a rollup rule checked?**

Ask in plain words. The plugin's tres-rollup-review skill, which measures a rollup rule's exact sub-transaction impact and flags problems, is meant to trigger on requests such as:

- "review this rollup rule"
- "what would this rollup rule actually match"
- "preview the rollup impact"
- "how many transactions would this rule catch"
- "validate my rollup rule"
- "check my pending rollup rules"

Its description also lists "is this rollup rule valid" and "review the rollup requests". Requests to design or propose new rollups are outside its scope and go to the tres-rollup-rules skill.